Claude Whiteboards is a Claude feature in which a team brainstorms with Claude on one shared board. Anthropic announced its general availability in a Claude changelog entry titled "Claude Whiteboards is now generally available." According to that entry, the feature had entered beta in November, and the move to general availability took it out of that beta.